Warp's "update triage" agent is a scheduled improver that runs in Oz, Warp's agent orchestration platform, and refines the skill file behind Warp's GitHub issue triage agent. In the example that Warp shared, it identified the concrete feedback signals in maintainer comments and proposed the smallest edit that captured them. The result was a pull request changing the inner triage skill, which holds the triage agent's domain knowledge, so that the "ready to spec" label is applied when an issue describes a real problem, even though the exact UI or UX shape is not yet defined.